The `/pre-meeting` skill in Anthropic's Claude for Financial Advisors plugin builds a client review prep document, and one of its data sources is email, for example Gmail or Outlook. It has Claude search for correspondence with the household's email address over a window that follows the review timeframe the advisor chose. A quarterly review looks back roughly the last 3-4 months, an annual review about 12 months, and an ad hoc review uses whatever span is appropriate to it.